**Where on claude.ai do I add the connector for a referenced bearer token?**

*The proxy side is finished: token stored, secrets file loaded. I can't find where to hook it up for our self-hosted Agent Proxy. Which menu is it?*

You add it as a custom connector in a Claude Tag bundle:

1. Go to **Organization settings > Claude Tag** and open a bundle that applies to your runners' sessions.
2. Under **What's in it**, click **Add**, choose **Connector**, and select **Custom connector**.
3. Set **Credential type** to **Bearer**.
4. Make sure the **Use secret references from your self-hosted agent proxy** checkbox is selected.

That checkbox lets you save the id of a secrets file entry in place of the token. If it's missing, don't type `secret:<id>` into the value field, because that text is saved as the secret itself.